**What Sections 8.3.5 to 8.3.9 of a Generated Protocol Cover**

Anthropic's clinical-trial-protocol skill, kept in the anthropics/healthcare repository, drafts clinical trial protocols for drugs and medical devices. Its Step 4 subskill, `04-protocol-operations.md`, includes instructions for five subsections on safety reporting, each with a target length: 8.3.5 Adverse Event Reporting (about 50 lines), 8.3.6 Serious Adverse Event Reporting (80 lines), 8.3.7 Reporting Events to Participants (30 lines), 8.3.8 Events of Special Interest (30 lines) and 8.3.9 Reporting of Pregnancy (40 lines). What comes out is a preliminary protocol. It is not approval from FDA or an institutional review board (IRB), and it is not medical, legal or regulatory advice.

Two of these subsections deal closely with the people enrolled. Subsection 8.3.7 names three triggers for informing participants: new safety information that may affect risk/benefit or willingness to participate, a Suspected Unexpected Serious Adverse Reaction (SUSAR) at this or another site, and a protocol amendment addressing new risks. The investigator provides a written summary, allows questions and documents the notification. When new risks are identified, the consent form is amended and sent to the IRB for approval, and currently enrolled participants are re-consented. The right to withdraw always remains.

Subsection 8.3.9 applies to pregnancy in a female participant and to pregnancy in the partner of a male participant. Either is reported to the sponsor within 24 hours of awareness. Women of childbearing potential (WOCBP) have a serum β-hCG test at screening and urine pregnancy tests at later visits, and participants self-report a missed menstrual period or suspected pregnancy. The report form captures the estimated date of conception, the estimated due date and the test result.